StubHub in Claude, according to its Claude marketplace listing, provides real-time access to three kinds of ticket information: live ticket availability, pricing and view quality. The same listing says this access comes "with an assistant that remembers your preferences". These descriptions are claims made by the StubHub listing on claude.com.